The `office_agents` values of `product_surface`, the field naming the product that a Claude Compliance API local session ran in, cover two product families. Claude for Microsoft 365 is reported by app as `office_agents/excel`, `office_agents/powerpoint`, `office_agents/word` or `office_agents/outlook`. The Claude add-ins for Google Docs, Google Sheets and Google Slides are reported as `office_agents/google_docs`, `office_agents/google_sheets` or `office_agents/google_slides`. A bare `office_agents` means that the session ran in Claude for Microsoft 365 or one of the Google add-ins, with the app not identified.